**Routing agent model calls through a cloud account or a gateway**

Agents on your own server can reach Claude through Amazon Bedrock, Microsoft Foundry, Claude Models on Google Cloud (Google managed), or a gateway that your team operates. With nothing configured, their calls go to the Claude API. In self-hosted Claude Managed Agents, whose access is arranged by contacting your Anthropic account team, this destination is called the inference provider.